**Are tool calls walled off from one another in a self-hosted sandbox?**

*My understanding was that Claude Managed Agents keeps each tool execution separate, even when I host the sandbox. A colleague disagrees. Who's right?*

Your colleague. For self-hosted sandboxes in Claude Managed Agents (beta), Anthropic's security boundary ends at the sandbox. Anthropic secures what it runs: session and work queue integrity, multitenant isolation, and agent-context minimization. Inside the sandbox, any separation between one tool execution and another is entirely up to you to design and enforce. Tools run there with whatever permissions your process holds, so give the process user the least privilege it needs and mount only the directories that your tools require.